The settings form of an internal HR-policy chatbot rejects `claude-sonnet-5` as malformed. Its author wrote a validation rule that expects two version numbers followed by an eight-digit date.

That rule describes older names. From the Claude 4.6 generation onward, model IDs on the Claude API carry no date, and they follow this pattern:

```text
claude-{name}-{major}[-{minor}]
```

The square brackets mark the minor segment as one that can be absent. Releases with a minor version include it: `claude-sonnet-4-6`, `claude-opus-4-6`, `claude-opus-4-7` and `claude-opus-4-8`. Major-version releases leave it off, so Claude Sonnet 5 is `claude-sonnet-5` and Claude Opus 5 is `claude-opus-5`.

The form should therefore accept names with one version number or two. If the chatbot still uses a model from before the 4.6 generation, the rule also has to allow dated IDs such as `claude-haiku-4-5-20251001`.